A shared error helper at a pet-sitting marketplace turns every "forbidden" response into the same advice: ask for a credential with more permissions. Twice this month the advice was wrong.

On the Compliance API, a 403 ordinarily means that a valid key lacks a scope the endpoint accepts, but two requests can be refused for other reasons. The first is reading a flagged message on the Safety Cases API, where a 403 can have other causes and other messages. The second is deleting a project or file on a project in the new projects experience, which organization settings can refuse. That refusal usually carries an error code.

The helper should note which request failed and check `error.details.error_code` when the response includes it. Without a code, the message tells the responses apart. Scope failures read `Missing required scopes.` and list the key's scopes after `Got:`.